**As reviewer on our EFS launch ticket, what evidence should I ask for before approving real traffic?**

Ask for two checks and one timestamp. This applies to Enterprise Frontier Safeguards (EFS, beta) on Claude Models on Google Cloud (Anthropic managed).

1. **Bucket:** After test requests sent with the new workspace's ID, new objects arrived under `safeguards-data/slab/` in your organization's folder. These are Sealed Safety Data only and don't show that Transcripts or Safety Cases arrive.
2. **Console:** On the Workspaces page, the workspace's **Cases, transcripts** field under **Data retention** shows your bucket.
3. **Time:** 10 minutes have passed since the first new object arrived.

If the field is missing or shows something else, or if another workspace already sends data to the bucket, the Anthropic account team must be contacted before real traffic starts.